**Feeding a dashboard from two places**

To chart how often the company's encryption key gets used, a developer at a music-lesson marketplace pulls events from Anthropic's Compliance API Activity Feed. The chart shows the day a teammate changed the key settings and nothing else, even though the app reads and writes stored data daily.

That result is expected with customer-managed encryption keys (CMEK). Changes to the CMEK configuration appear in the Compliance API Activity Feed. Key operations, such as Anthropic asking the key management service (KMS) to wrap or unwrap a data key, don't appear there.

The usage chart should read from the cloud's audit log, which can record every operation Anthropic performs with the key. With some providers that logging has to be turned on first. The Activity Feed remains the right input for a second panel showing configuration changes.